An event-planning agent asks a staff member to confirm a venue, then carries on with other tasks while the question sits unanswered. The developer assumed that any wait on a human was free, yet runtime kept adding up. The agent runs on Claude Managed Agents with async tools, and that explains the charge. A session with async tools stays in `running` status while other work continues, even when a tool call is waiting for an answer.

Session runtime accrues whenever the status is `running`, at $0.08 USD per session-hour, so that stretch is billed. Only `idle`, `rescheduling` and `terminated` time is excluded. The developer should estimate runtime from time in `running` status, without subtracting pending tool calls. Anthropic's rate doesn't apply on Amazon Bedrock, where AWS bills sessions.